A debate-practice app is trialling three opponents for its users: Claude Fable 5.2, Claude Opus 5.6, and Claude Sonnet 5.6. The developer changes only the model name between runs and assumes every other setting matches.

One setting does not match. All three models have adaptive thinking always on, meaning the model decides how much to think, steered by the effort parameter. The default for that parameter on the Claude API differs: `high` for Claude Fable 5.2, and `medium` for both Claude Opus 5.6 and Claude Sonnet 5.6. With effort left unset, the trial compares one model at `high` against two at `medium`.

Setting the same effort value explicitly on all three removes that difference. If the app later adds another model, its default effort value is worth checking first, because a model with no default effort value does not support the parameter.